**We ran a pile of throwaway test sessions on Claude Managed Agents last month. Have those conversation logs expired by now?**

Expect them to still exist unless someone on your team removed them. In Claude Managed Agents, a session is a stateful resource, and its transcript (the log you're describing) persists until you delete it. If you want the test transcripts gone, deleting them is your step to take.

The related data handling status is that Managed Agents is not eligible for zero data retention (ZDR), except for self-hosted Managed Agents under Legacy ZDR. That status applies to `/v1/sessions` along with `/v1/agents` and `/v1/environments`. Managed Agents is a beta API that requires the `managed-agents-2026-04-01` header.